**Q: I withdrew my plugin from review for Anthropic's directory last month, and it vanished from my list. I assume I need to move it to a new repo to try again?**

There's no need to move it. In the developer portal at claude.ai/directory/manage, submit the same GitHub repository and the same path, meaning the folder that holds the plugin. Doing so reopens the submission you withdrew.

It vanished because **Withdraw submission** removes a submission from your list and takes it out of scanning and review. A different repository or folder would require a new submission, since a submission's repository and folder can't be changed after you submit.